Safety reasons are the one exception to the expectation that investigators try to keep participant discontinuation and withdrawal to a minimum. Participants themselves remain free to leave the study voluntarily or to stop the study intervention whenever they choose. Both points are made in Section 7.2, Participant Discontinuation/Withdrawal from the Study, of the NIH/FDA protocol template that Anthropic's anthropics/healthcare repository provides for its clinical-trial-protocol skill.